**Marketing reports as a PDF, dashboard, shared page or roll-up**

A marketer who needs results in a deliverable form can get a live Looker Studio (Data Studio) dashboard, a designed PDF that spans every connected platform, a white-label Google Ads page that can be shared, or agency roll-ups. The Claude marketplace listing for OG Ads Manager describes these as marketing reports made with Opus Growth, and it places them in the `client-reporting` component.